**Q: I'm new to this. My OpenTelemetry collector wants an auth token on each request. Where does it go in Anthropic's Terraform telemetry destination, and can I look it up later?**

It goes in `headers_wo` on the `anthropic_beta_telemetry_destination` resource of the Anthropic Terraform provider. This optional argument is a map of strings holding the request headers that the API sends with every delivery. The typical entry is your collector's authentication header, for example `authorization`.

You can't look the token up afterwards. The argument is sensitive and write-only, and the API never returns the values. Reads show only `header_names`, a read-only list of the names of the registered headers, so you can confirm that `authorization` is registered without seeing its value. Setting a write-only argument needs Terraform 1.11 or later.